`skills` and `tools` on the resolved `agent` of a Managed Agents session are typed arrays in the beta Claude API. The resolved agent is the snapshot of the agent taken when the session was created. Each `skills` entry is either a `BetaManagedAgentsAnthropicSkill`, an Anthropic-managed skill, or a `BetaManagedAgentsCustomSkill`, a custom skill created by a user. Each `tools` entry is one of `BetaManagedAgentsAgentToolset20260401`, `BetaManagedAgentsMCPToolset` or `BetaManagedAgentsCustomTool`.